**Draining messages after a Zoom Video SDK join on Windows**

After calling `joinSession`, a Zoom Video SDK app on Windows keeps processing window messages while it runs. An inner loop calls `PeekMessage(&msg, NULL, 0, 0, PM_REMOVE)` until nothing is left, and each message it retrieves gets `TranslateMessage(&msg)` followed by `DispatchMessage(&msg)`. The outer loop then calls `Sleep(10)` and repeats. This construction is the Windows message loop, step five of the VSDK_SkeletonDemo pattern, and the Zoom plugin's samples guide in Anthropic's knowledge-work-plugins repository flags it with the word CRITICAL.